`editorMode` selects the key binding mode for the Claude Code input prompt. It is a string with two values: `"normal"`, the default, gives standard key bindings, and `"vim"` gives vim-style editing with NORMAL, INSERT, and VISUAL modes. The key can go in any settings file: user, project, local, or managed. In `/config` it appears as **Editor mode**, which writes the key to user settings.

```json
{
  "editorMode": "vim"
}
```